Kwame is a Primary Owner of a city engineering bureau's Claude for government organization. Five surveyors start Monday, and he begins drafting a request to the tenant administrators for more places, expecting a wait.

He doesn't need to send it, because his organization manages its own billing account, the funding pool that pays for it. In that arrangement a Primary Owner sees the account's seat pool in the **Seats** section of the **Billing** page in the organization admin portal. To change the allocation:

1. Enter the number wanted for each tier.
2. Click **Save**.

The change takes effect immediately, although a save can be refused, so Kwame should confirm that it went through. If the tenant administrators managed the account instead, he would have to ask one of them.